**I assumed any activated bucket in our org can be attached to any of our Claude workspaces. One just refused with something about a profile.**

Activation isn't the only condition. In Enterprise Frontier Safeguards (EFS, in beta), a customer-owned bucket and the workspace you attach it to must have the same user profile, or both must have none. Any other pairing, including a profile on only one side, makes the Admin API attach request fail with `storage_profile_mismatch` in `error.details.error_code`.

Read the error's `message`, which says what to do, and follow it. The failed request changed nothing unless that `message` lists changes that were saved.